**How to cache a search tool's output with the Go tool runner**

This guide uses the beta tool runner in the Claude Go SDK, which executes tools and loops until Claude finishes. The goal is to mark a tool result with `cache_control` for prompt caching.

**Step 1: define the tool.** `toolrunner.NewBetaToolFromJSONSchema` takes a name, a description and a handler, and returns the tool plus an error. The handler receives a context and a typed input (here `SearchDocumentsInput`, your own struct with a `Query` field) and returns an `anthropic.BetaToolResultBlockParamContentUnion` and an error.

**Step 2: set the cache marker in the handler.** The Go runner cannot currently set `cache_control` on the outer `tool_result` block, so the marker belongs on the text block that the handler returns.

```go
searchDocuments, err := toolrunner.NewBetaToolFromJSONSchema(
	"search_documents",
	"Search documents for relevant information.",
	func(ctx context.Context, input SearchDocumentsInput) (anthropic.BetaToolResultBlockParamContentUnion, error) {
		return anthropic.BetaToolResultBlockParamContentUnion{
			OfText: &anthropic.BetaTextBlockParam{
				Text:         fmt.Sprintf("Found 3 documents matching: %s", input.Query),
				CacheControl: anthropic.NewBetaCacheControlEphemeralParam(),
			},
		}, nil
	},
)
if err != nil {
	log.Fatal(err)
}
```

**Step 3: create and run the runner.** `client.Beta.Messages.NewToolRunner` accepts a slice of tools and an `anthropic.BetaToolRunnerParams` that wraps the message parameters. `RunToCompletion(ctx)` hands back the final message and an error.

```go
client := anthropic.NewClient()
ctx := context.Background()

runner := client.Beta.Messages.NewToolRunner(
	[]anthropic.BetaTool{searchDocuments},
	anthropic.BetaToolRunnerParams{
		BetaMessageNewParams: anthropic.BetaMessageNewParams{
			Model:     anthropic.ModelClaudeOpus5_6,
			MaxTokens: 1024,
			Messages: []anthropic.BetaMessageParam{
				anthropic.NewBetaUserMessage(anthropic.NewBetaTextBlock(
					"Search for information about the climate of San Francisco",
				)),
			},
		},
	},
)

finalMessage, err := runner.RunToCompletion(ctx)
if err != nil {
	log.Fatal(err)
}
fmt.Println(finalMessage)
```

Check both errors: one comes from building the tool and the other from running the loop.